The phrase "actually decided" sets the scope of a decision-log prompt in Claude Cowork, where Claude summarizes a long thread or email chain into a log entry. Asking for what was actually decided tells Claude to skip the deliberation. The resulting entry gives the outcome, the owners and the open questions, and leaves out the back-and-forth that led there.